A frontend lead called Hiro prefers JavaScript, so his bar at the bottom of Claude Code comes from a Node.js script. Running `execSync` for git on each update is sluggish, and he wants to store the answers briefly.

The Claude Code status line gives the script JSON on stdin. Once that is parsed into `data`, a Node.js script takes the per-session `session_id` and builds a path in the temp directory:

```javascript
const fs = require('fs');
const os = require('os');
const path = require('path');

const sessionId = data.session_id;
const CACHE_FILE = path.join(os.tmpdir(), `statusline-git-cache-${sessionId}`);
const CACHE_MAX_AGE = 5; // seconds

const cacheIsStale = () => {
    if (!fs.existsSync(CACHE_FILE)) return true;
    return (Date.now() / 1000) - fs.statSync(CACHE_FILE).mtimeMs / 1000 > CACHE_MAX_AGE;
};
```

A missing file makes the cache stale, and so does an age above `CACHE_MAX_AGE`. Both `Date.now()` and `mtimeMs` are divided by 1000 so that the comparison is in seconds.